A developer building a plant-care app lets users photograph a sick houseplant, and the backend sends the same photo to Claude again with every follow-up question. The Claude Files API removes those repeat uploads: the image is stored once and receives a `file_id`, an identifier that Messages API requests can point to. With the Anthropic Python SDK (0.124.0 or later, `client.files`, no beta header), upload the photo as a `(filename, content, content_type)` tuple, then place an `image` block next to a text block.

```python
import anthropic

client = anthropic.Anthropic()

image_file = client.files.upload(
    file=("photo.png", open("photo.png", "rb"), "image/png"),
)

response = client.messages.create(
    model="claude-opus-5-6",
    max_tokens=16000,
    messages=[{
        "role": "user",
        "content": [
            {"type": "text", "text": "What's in this image?"},
            {
                "type": "image",
                "source": {"type": "file", "file_id": image_file.id}
            }
        ]
    }],
)
```

Uploading is free, and the image content used in a message is billed as input tokens. The Files API is not available on Amazon Bedrock or Google Vertex AI.